**Q: An organization policy in Google Cloud seems to be stopping me from giving Anthropic access to our KMS key. Which one, and what's the fix?**

It's likely domain restricted sharing. On Google Cloud KMS, that organization policy blocks the grant to Anthropic's service account, so verification of your customer-managed encryption key (CMEK) fails until you add an exception.

To see whether the grant is on the key, run:

```bash
gcloud kms keys get-iam-policy <your-key-name> \
  --project=<your-project-id> \
  --location=<region> \
  --keyring=<your-keyring-name>
```

After the exception is added and the grant is in place, run the check again, for example with **Verify** in the Claude Console.